**Q: So I'm writing a bot with the Zoom Video SDK for Linux, and I figured the video helper is how I'd start and stop another participant's camera stream. Is that what the helpers are for?**

No. The Zoom plugin's video-sdk skill in Anthropic's knowledge-work-plugins repository states that feature helpers control your own streams and actions, and that they do not control other users' streams. Feature helpers are the objects you get from the root `IZoomVideoSDK` singleton through getters like `getVideoHelper()` and `getAudioHelper()`. Calling `startVideo()` or `stopVideo()` on `IZoomVideoSDKVideoHelper` affects the local user's camera, which here is your bot's. If what you want is to receive another participant's video, go through that participant's `IZoomVideoSDKUser` object and subscribe to its `GetVideoPipe()`.